**One failure flag is too few**

In a podcast-publishing tool, a hand-written loop drives both a hosting website and a desktop audio editor. It keeps a single "something failed" flag per turn, so one bad keystroke in the editor also cancels the website work.

With the beta browser and computer toolsets in the Python and TypeScript SDKs, a loop written without the tool runner has to follow three rules:

1. Read the call's `toolset_name`, which is `browser` or `computer`. Answer it with `tool_result` (TypeScript: `toolResult`) on the instance whose `toolset_name` (TypeScript: `toolsetName`) matches.
2. Track failed calls in each turn separately for each toolset, so a computer failure skips only the turn's later computer calls.
3. Answer a skipped call with that toolset's own skipped-call text. The browser toolset and the computer toolset each have their own.

The SDK's tool runner does this routing and per-toolset skipping when it runs the loop.